School lunch menus reach a parents' meal-calendar app by three routes. Some kitchens email a PDF, some post one on their website, and one cook simply types the week's dishes into a form. The Go developer has sketched a converter to force everything into a single format before Claude reads it.

Document input in the Claude API makes the converter unnecessary. The Anthropic Go SDK's generic helper `anthropic.NewDocumentBlock` accepts any source type, and the struct is chosen by where the content is:

```go
b64 := base64.StdEncoding.EncodeToString(pdfBytes)

emailed := anthropic.NewDocumentBlock(anthropic.Base64PDFSourceParam{Data: b64})
posted := anthropic.NewDocumentBlock(anthropic.URLPDFSourceParam{URL: "https://..."})
typed := anthropic.NewDocumentBlock(anthropic.PlainTextSourceParam{Data: menuText})
```

PDF bytes in memory use `Base64PDFSourceParam`, a PDF at a web address uses `URLPDFSourceParam`, and plain text uses `PlainTextSourceParam`. Any of the blocks can go into `anthropic.NewUserMessage` next to a text block with the question.